**Q: For the `get_quote` tool in Anthropic's customer support agent guide, I assumed mileage was optional and that year was free text. Did I misremember?**

A: On both counts. The tool's `input_schema`, which tells Claude what arguments the tool accepts, has `"type": "object"` and five properties, and every one of them appears in `required`. Only `make` and `model` are strings. `year`, `mileage` and `driver_age` are integers, and each property has its own description.

```python
"input_schema": {
    "type": "object",
    "properties": {
        "make": {"type": "string", "description": "The make of the vehicle."},
        "model": {"type": "string", "description": "The model of the vehicle."},
        "year": {
            "type": "integer",
            "description": "The year the vehicle was manufactured.",
        },
        "mileage": {
            "type": "integer",
            "description": "The mileage on the vehicle.",
        },
        "driver_age": {
            "type": "integer",
            "description": "The age of the primary driver.",
        },
    },
    "required": ["make", "model", "year", "mileage", "driver_age"],
},
```

Here `model` means the vehicle's model, not the Claude model.